Harness and Vantage are the two FinOps platforms among the partners with ready-to-use integrations for Claude API usage and cost. Harness handles cloud and AI cost management, while Vantage focuses on LLM cost and usage observability. A third partner on the cost side, CloudZero, is a cloud intelligence platform for tracking and forecasting costs.